Priority Tier assignment on the Claude API depends on the capacity available when a request is handled. Priority Tier is the legacy service tier, for organizations with an existing commitment, that ranks requests above all others. Anthropic assigns a request to it when the organization has sufficient Priority Tier capacity in input tokens per minute and in output tokens per minute. Otherwise the request proceeds at standard tier, the default with best-effort availability.